A tool definition edit has the widest caching impact in the Claude API. The prompt cache follows the order `tools` → `system` → `messages`, and a change invalidates its own level plus every later one, so modifying a tool discards all three caches. On models with preserved thinking there is a second consequence: thinking blocks located after the edit become invalid, and a request that sends them back can fail with a 400 error. Changing tools by appending a message avoids that error.